On the first test day, an online bookshop's prompt-review endpoint rejects every incoming call. The developer wrote code to confirm that the sender is Anthropic, and it finds nothing to check.

The endpoint is the AI security server for Inference hooks, the Claude Enterprise feature in which Anthropic posts governed conversation transcripts to an organization's HTTPS service for an allow or deny verdict. Anthropic signs those requests according to the Standard Webhooks specification, and the signature is what lets the server verify their origin. Signing has a precondition, though: it applies only once the organization has generated its signing secret.

The first thing to confirm is whether that secret exists. Configuring Inference hooks takes the `organization:manage` permission, so the developer asks an Owner or Primary owner to generate it, then verifies each request's signature as Standard Webhooks describes.